**Q: We run Claude on Google Cloud, the Anthropic-managed offering. Our chats get long and we want to trigger a summary ourselves. Which models can do that?**

The feature that fits is on-demand compaction, where your application sends the `compaction` parameter and Claude answers with a summary of the conversation. On Claude Models on Google Cloud (Anthropic managed), it is in beta through the Messages API for 17 models:

- Claude Fable 5.2, Fable 5.1 and Fable 5
- Claude Mythos 5.2, Mythos 5.1 and Mythos 5
- Claude Opus 5.6, Opus 5.5, Opus 5, Opus 4.8, Opus 4.7 and Opus 4.6
- Claude Sonnet 5.6, Sonnet 5.5, Sonnet 5 and Sonnet 4.6
- Claude Haiku 5.5

Requests need the `compact-2026-09-04` beta header.